**From a dollar field in a settings form to a valid session budget**

An internal tool lets operators type a spending limit in dollars before it launches a session on Claude Managed Agents (beta, header `managed-agents-2026-04-01`). The form's value can't be passed straight through, because the session's `budget` object has its own format.

The limit lives in `max_list_cost` (`maxListCost` in Java and PHP, `MaxListCost` in C# and Go). That field holds exactly two values:

- `amount` (`Amount` in C# and Go) is a whole number of US cents, written as a string.
- `currency` (`Currency` in C# and Go) accepts only `USD` at present, so the form needs no currency picker.

The conversion multiplies by one hundred and adds quotes:

| Operator types | `amount` to send |
|---|---|
| $1.25 | `"125"` |
| $5 | `"500"` |
| $40 | `"4000"` |

Sending `"40"` for the last row would cap the session at forty cents. The quotes matter too: the API takes a string and not a number, so that no floating-point rounding is ever applied to the amount.

One more field completes the object. The budget's `type` (`Type` in C# and Go) is always `limit`, so the tool can hard-code it. For the first row of the table, the Python SDK call is:

```python
session = client.beta.sessions.create(
    agent=agent.id,
    environment_id=environment.id,
    budget={
        "type": "limit",
        "max_list_cost": {"amount": "125", "currency": "USD"},
    },
)
```

Here `agent` and `environment` are resources created beforehand. The tool has to collect the limit before this call, since a budget can't be added to a session created without one. On Amazon Bedrock, the sample may need changes.